`managed_auth_mode` is a string field on two Claude Compliance API activities about enterprise managed authorization (auto-connect) for MCP servers: `mcp_server_managed_auth_issuer_registered` and `mcp_server_managed_auth_token_exchanged`. Both are returned by GET `/v1/compliance/activities`. The value "claude" means Claude-issued auth, in which Claude issues the identity assertions. The value "sso" means IdP-managed auth, in which the organization's identity provider issues them.